A wedding planner opens a Claude organization in the morning, connects it to a seating-and-schedule assistant at noon, and gets failures all afternoon. The assistant's developer shows a "buy credits" prompt only on HTTP `402`, so the planner never sees it.

Linked billing (Claude Platform OAuth, beta) lets an app charge Claude API requests to a customer's organization, and a new organization can link before its billing is set up. The two no-money cases return different errors:

| Customer's state | Error |
| --- | --- |
| Billing not set up | 403 `user_profile_not_billable` |
| Billing set up, no credit | 402 `linked_organization_spend_limit_reached` |

The developer should ask the planner to buy credits on the Billing page, platform.claude.com/spending/billing, and then send the request again. A purchase can take some time to apply, so if either error still appears, try again later.